Workflow runs, a beta part of Claude Managed Agents in which the server executes an agent-written program that runs many agents, support these Opus, Sonnet and Haiku models:

- Opus: `claude-opus-5-6`, `claude-opus-5-5`, `claude-opus-5`, `claude-opus-4-8`, `claude-opus-4-7`, `claude-opus-4-6`, `claude-opus-4-5-20251101`
- Sonnet: `claude-sonnet-5-6`, `claude-sonnet-5-5`, `claude-sonnet-5`, `claude-sonnet-4-6`
- Haiku: `claude-haiku-5-5`, `claude-haiku-4-5-20251001`

Several Fable and Mythos models are supported as well.